On Claude Platform, "tool use" and "function calling" refer to one and the same feature. It gives Claude the ability to invoke functions, and those functions come from two places: the developer can write them, or Anthropic can supply them. A `get_weather` function is an example of the first kind, and the web search tool is an example of the second. Tool use is the mechanism by which an application connects Claude to external tools and APIs.